Hannah wrote a CI step that falls back to "zero bugs" whenever it can't parse Claude's review result. A colleague asked whether that could let unreviewed code through, and it could.

Code Review, the managed service in which Claude reviews GitHub pull requests, puts its finding counts in the severity line, the first line of the `Claude Code Review` check run's Details text. This GitHub CLI command reads it:

```bash
gh api repos/OWNER/REPO/check-runs/CHECK_RUN_ID --jq '
  (.output.text | split("\n") | first
 | scan("^<!-- code-review-severity: (.*) -->$")[0] | fromjson)?
  // error("no severity line")'
```

When the line is missing, the command prints an error containing `no severity line` in place of counts and exits with a non-zero status. Hannah should drop her fallback and treat that outcome as no verdict rather than as zero findings.